**How to publish a skill with the Anthropic Terraform provider**

The `anthropic_skill` resource turns a folder of files into a skill. These steps take you from files on disk to a published version.

1. Pick one top-level folder name. It has to equal the `name` in the frontmatter of `SKILL.md`.
2. Add a `file` block for each file. Its `path` gives the file's location in the skill, and every `path` begins with that same folder. `SKILL.md` goes directly inside the folder, with no subfolder in between.
3. Supply each file's data in exactly one way. Use `source` for the path of a file on disk, which may be binary, or `content` for text typed into the configuration.

```hcl
resource "anthropic_skill" "example" {
  # other arguments omitted

  file {
    path   = "my-skill/SKILL.md"
    source = "my-skill/SKILL.md"
  }

  file {
    path    = "my-skill/notes.md"
    content = "Keep summaries short."
  }
}
```

4. Run `terraform apply`. Any later apply that changes a file publishes another version, and `latest_version_id` reports the newest. Agents whose `skills` argument lists the skill with no `version` use the latest one.

**Before you rename.** Editing a file adds a version, but changing `display_name` or the `name` in `SKILL.md` replaces the skill, and the replacement deletes every version. The `deletion_protection` argument, which stops the provider from destroying or replacing a resource, defaults to `true`, so a plan with either rename fails until you turn it off. The provider reads that setting from state, which means turning protection off takes an apply of its own ahead of the rename.